Sana types `/mcp` in Claude Code and finds that the database helper she runs on her laptop has vanished from the list. Another server, which she reaches at a `localhost` address, is still there.

Her admin turned off **Allow local MCP servers** on the **Connectors** page of the Enterprise Admin Console. With that switch off, Claude Code 2.1.335 or later doesn't start the local (stdio) MCP servers that developers, projects, and plugins add, and those servers disappear from `/mcp`. The switch doesn't cover servers at a URL, including a `localhost` address, which is why the second server survived.

Admins should tell developers about the missing servers. They should also look for hooks that check tool calls through a local server, because such a hook stops checking the calls once its server no longer starts. The setting applies while a developer is signed in to the organization.